**One match out of several is enough**

Not every signature on a request has to be valid for the request to be accepted. An AI security server (the HTTPS service that Inference hooks call for verdicts, a feature limited to Claude Enterprise) joins the delivery ID, the signing timestamp and the untouched body with periods, then computes an HMAC-SHA256 of the result. If that value equals even one of the space-separated candidates under a constant-time comparison, the request is authentic. The candidates are the `v1,<base64>` values of the `webhook-signature` header, the signed string is `{webhook-id}.{webhook-timestamp}.{raw body bytes}`, and the scheme is Standard Webhooks.